A fintech platform team compares its transcript export with its list of engineers who use Claude Code. Several active engineers have no records at all. Some of them authenticate with a Claude Console Developer API key, and others go through Amazon Bedrock.

The gap follows from how the Compliance API captures local sessions, the ones that run on users' machines. Capture is tied to the Compliance API being enabled for the organization, and it applies while users are signed in with their Claude Enterprise account.

The session endpoints leave out Claude Code sessions authenticated with a Claude Console Developer API key. They also leave out those run through a third-party cloud platform such as Amazon Bedrock, Claude Models on Google Cloud (Google managed), or Microsoft Foundry. For capture to apply, these engineers need to use Claude Code signed in with their Claude Enterprise account.